**Q: We need to reconcile three years of vendor contracts, and one agent keeps taking forever. Do I have to open several sessions and stitch the outputs together myself in Claude Managed Agents?**

Not necessarily. Claude Managed Agents has multiagent orchestration, currently in beta (header `managed-agents-2026-04-01`), in which the agent that your session runs coordinates other agents inside that one session to finish complex work. Two properties make this useful for a job like yours. The agents can act in parallel, which can shorten the time to completion. Each agent also has its own isolated context, which helps improve the quality of the output. You configure it in the `multiagent` block of the agent's definition.